The invention-intake skill in Anthropic's claude-for-legal ip-legal plugin tells Claude to wait for answers to its intake questions and not to proceed on a half-disclosure. Its stated reason is that a screen of "a new machine learning thing that helps users" is worse than no screen. A different path applies when the disclosure is a formal invention disclosure form (IDF) from an IPMS or a template: Claude is to extract the intake fields from the form and ask only for what is missing.